An agency maintains a wedding-planning product on the Claude API with a chat tab for couples and a tab where an agent searches venues through tools. With thinking on, both tabs show the same spinner, and the lead developer wants to know what could replace it.

The `display` field on Claude's thinking configuration offers three kinds of output during thinking. One streams nothing readable, which can let the final text start sooner although the thinking still runs in full. Another streams a readable summary, suited to the couples' chat, though on some models it appears only once thinking ends. The third streams short progress notes that some models write between tool calls, suited to the venue-searching agent. Which values exist, and which is the default, depends on the model, so the developer confirms them for the model in use and evaluates each tab's setting.